The fifth and final step of the Token + Scope Playbook, a troubleshooting file in the partner-built Zoom plugin in Anthropic's knowledge-work-plugins repository, is to confirm the token's account and app. It notes that mixups happen if Zoom tokens are created from multiple environments (dev/stage/prod) or multiple accounts. To sort this out, the playbook says to ask for three things: the app type, the account id in human-readable form, and the exact endpoint being called.